Two single-cell datasets from different technologies may not contain the same genes. The overlap can be found with `adata1.var_names.intersection(adata2.var_names)`, which gives the genes present in both AnnData objects. When that overlap turns out too small, two remedies are proposed: gene mapping, or imputation of the genes that are missing. Both the check and the remedies come from the scvi-tools skill's sysVI (System Variational Inference) reference, found in the bio-research plugin of `anthropics/knowledge-work-plugins`.